A university lecturer is assembling a reading list on agents. He wants to tell students where to look for something they can launch as an app and where to look for something they can read through as a notebook.

Anthropic's two repositories divide along that line. Runnable apps belong in anthropics/claude-quickstarts, while anthropics/claude-cookbooks keeps the notebook demos. The road trip planner, an example for Claude Managed Agents (Anthropic's hosted runtime for stateful, tool-using agents), shows the rule being applied. It once lived in claude-cookbooks and was moved to claude-quickstarts, with this reason given: "It is a runnable app rather than a notebook."

The lecturer can therefore list the planner as an app at `managed-agents/roadtrip-planner` in claude-quickstarts, and send students who want notebooks to claude-cookbooks for demos such as `CMA_coordinate_specialist_team.ipynb`.